The Claude API, Claude Platform on AWS, and Claude Models on Google Cloud (Anthropic managed) share one support pattern for prompt caching, the feature that cuts cost and processing time by resuming from a cached prompt prefix. On these three platforms the status depends on which API is used:

| API | Status | Models |
| --- | --- | --- |
| Messages API | Available | All models |
| Managed Agents | Beta | All models |

The choice of model does not change the status, since both rows cover all models.